Dmitri's Windows app sits in on a startup's weekly product demos. Sometimes it has the right to record and sometimes it doesn't, so he wants it to check first and ask for the right when it is missing.

Recording permission is required for raw screen share data, and the Zoom plugin's Windows screen share capture example (anthropics/knowledge-work-plugins) tests for it on the `IMeetingRecordingController`, the Meeting SDK's recording controller. It calls `CanStartRecording(false, 0)`. When the result is anything other than `SDKERR_SUCCESS`, it calls `RequestLocalRecordingPrivilege()` to ask for permission and returns false. Otherwise it returns true.

```cpp
bool checkPermission() {
    SDKError err = g_recordController->CanStartRecording(false, 0);
    if (err != SDKERR_SUCCESS) {
        std::cout << "Requesting recording permission..." << std::endl;
        g_recordController->RequestLocalRecordingPrivilege();
        return false;
    }
    return true;
}
```